**Not now**, **Never for this plugin** and **Disable all LSP recommendations** are the three options for declining Claude Code's **LSP plugin recommendation** dialog, which offers to install a code intelligence plugin for a language server found on your `PATH`. **Not now** closes the dialog and leaves a later session free to offer the plugin again; the **Esc** key has the same effect. **Never for this plugin** ends the dialog for that one plugin. **Disable all LSP recommendations** ends it for every language.